**I never set `toolSearchEnabled` in Claude Desktop, so tool search is off, right?**

Not necessarily. In Claude Desktop on third-party (3P) deployments, tool search loads MCP tool definitions only when Claude needs them, and its state with the key unset depends on the connection:

- **Gateway:** on, unless you set `false`.
- **Vertex AI, Bedrock or Bedrock Mantle with a base URL at Amazon's or Google's own host:** on. PrivateLink and Private Service Connect names count as Amazon's or Google's.
- **Those three providers with any other base URL:** off, unless you set `true`.
- **Foundry:** off, unless you set `true`.

The key, available since version 1.21459.0, has no effect on the Claude API or on those three providers with no base URL.